**A product developer asks:** We're adding a "remove" button beside each file Claude generated in a chat, backed by the Claude Compliance API. Can every row get the button?

**Answer:** No. Check the ID prefix first, since a chat message's `generated_files` array holds two forms and they differ on deletion.

A file whose ID looks like `claude_gen_file_...` can't be deleted on its own, so that row should have no button. Trying the file endpoints (`/v1/compliance/apps/chats/files/*`) doesn't get around this. They reject that form with a 400 `Invalid claude_file_id format` error.

A file whose ID looks like `claude_file_...` has its own procedure. Follow the steps under "Content that remains after a delete" in the Compliance API documentation.